**`processWrapper` and `CLAUDE_CODE_PROCESS_WRAPPER`**

`processWrapper` is the Claude Code managed setting that names the corporate launcher, the program through which Claude Desktop on 3P starts Claude Code for Code sessions. `CLAUDE_CODE_PROCESS_WRAPPER`, placed in the `env` block of Claude Code's managed settings, does the same job, and either one can be used. Adding them takes care: new Claude Code managed settings can replace Claude Desktop's policy, the sandbox included. Administrators follow the procedure called "Add a key to Claude Code managed settings" when they add either one.